`has_more` is a boolean in the response of the Claude API's List RBAC Group Members endpoint (`GET /v1/organizations/rbac_groups/{rbac_group_id}/members`). It indicates whether more results exist in the requested page direction. It is returned beside `data` and `next_page`, and the example 200 response shows it like this:

```json
"has_more": false
```

The endpoint belongs to the RBAC Groups API, available to Claude Enterprise organizations only.